An automation developer wrote a Claude Code agent whose definition lists the tools that it may and may not use. Interactive sessions respected the lists, but her nightly script, which runs Claude Code with `--print`, did not, so she considered wrapping the job in extra guard code.

An upgrade solves this. Claude Code 2.1.119 (April 23, 2026) made `--print` mode honor the agent's `tools:` and `disallowedTools:` frontmatter, the fields at the head of the agent definition, matching interactive-mode behavior. The same release made `--agent <name>` honor the agent definition's `permissionMode` for built-in agents.

She can keep the tool lists in the frontmatter and rely on them in both modes, after checking with `claude --version` that the nightly machine runs 2.1.119 or later. The `permissionMode` change was stated for built-in agents.